**Claude Managed Agents: what follows a user event**

Claude Managed Agents (beta) does five things when an application sends a user event, such as a `user.message`, to a session, which is a running agent instance within an environment:

1. It provisions a sandbox, built according to the environment configuration.
2. It runs the agent loop, in which Claude determines which tools to use based on the message.
3. It runs tools, such as file writes and bash commands, inside the sandbox.
4. It streams events, giving the application real-time updates.
5. It goes idle, emitting `session.status_idle` when the agent has nothing more to do.